**Q: We have two primary endpoints and expect some gaps in the data. What does the template in Anthropic's clinical-trial-protocol skill ask for, and is an alpha adjustment unavoidable?**

For each primary endpoint, Section 9.4.2 of `FDA-Clinical-Protocol-Template.md` in anthropics/healthcare asks how missing data will be handled, for example the type of imputation technique, if any, with a justification. It also asks for the approach to outliers, nonadherence and participants lost to follow-up. On adjustment, the template allows two paths when there is more than one primary endpoint or more than one analysis of a particular endpoint: state the statistical adjustment used for Type I error criteria, or give reasons why it was considered unnecessary.